A product manager has watched a tutorial's question-answering system run on one model and asks whether the team could try the same setup on others before deciding anything.

The tutorial is `guide.ipynb` in the Retrieval Augmented Generation (RAG) cookbook of Anthropic's claude-cookbooks repository. That notebook used Claude Haiku with default sampling settings. The cookbook's end-to-end evaluation goes further and uses the Promptfoo evaluation tool to experiment with different models.

This works through providers, the part of a Promptfoo config that says what the prompts are sent to. Promptfoo can connect to many different LLMs from different platforms this way. In the cookbook, the end-to-end providers are defined in `promptfooconfig_end_to_end.yaml`, along with the prompts, tests and output. Promptfoo documents its providers at https://www.promptfoo.dev/docs/providers.